**I noticed a user location object in the Claude Managed Agents API types. Does it expect the user's exact position?**

No, it is approximate by definition. In the Claude Managed Agents beta Agents API, the object is `BetaManagedAgentsUserLocation`, and the API reference describes it as "Approximate user location for search result localization." Its purpose is to localize search results, that is, to adapt them to roughly where the user is. An exact position is not what the object represents. If you want an agent's search results localized for a user, `BetaManagedAgentsUserLocation` is the type that carries that approximate location.